Two deployment styles are on the table at a subtitle-timing service: one process that stays up all day, or a short-lived container for every job. The developer would rather not learn a separate library for each.

Claude Managed Agents covers both with one SDK class. For a `self_hosted` environment, where tools run on the service's own infrastructure, `EnvironmentWorker` wraps the loop of polling, dispatching and executing tools. It has two entry points.

`.run()` is the always-on option: it claims work and keeps looping until cancelled, which suits the all-day process. The second method, spelled `.handle_item()`, `.handleItem()` or `.HandleItem()` depending on the SDK language, services one work item that has already been claimed, and it does no polling. It suits the per-job container, provided that something else does the claiming, as when `ant beta:worker poll --on-work` launches the container.